**Q: I'm new to Zoom's APIs. My script has to see which users belong to each Contact Center region and then add some people to a region. What permissions does that involve?**

Two classic OAuth scopes are involved, a scope being a named permission that Zoom associates with a set of APIs. For viewing, `contact_center_region:read:admin` ("View all contact center region information") covers Get a region, List regions and List a region's users. For changes, `contact_center_region:write:admin` ("Manage all contact center region information") covers Create a region, Update a region, Delete a region and Assign users to a region.

Your lookup step uses List a region's users from the read scope, and your second step uses Assign users to a region from the write scope. These mappings are listed in the `classic-scopes.md` file of the Zoom plugin for Claude.